Access Transparency on Claude Platform records when Anthropic personnel access covered data. Turning on Enterprise Frontier Safeguards (EFS) for a workspace also turns on Access Transparency for that workspace, and the change is permanent. Recording may not start right away: Access Transparency might record nothing for up to 2 hours after it turns on.